# Checking the Numbers: Steps 3 to 5 of TRES Finance Onboarding

The TRES Finance plugin for Claude Code covers blockchain accounting workflows, ledger management and transaction analysis. Its `tres-onboarding` skill brings a new entity, customer or account into TRES Finance through eight sequential steps, each handled by a dedicated sub-skill. After wallets are uploaded and their on-chain data is collected, three steps examine the resulting figures.

**Validation comes first.** Step 3, Validate Balances, calls `tres-asset-balance-validation`. That skill sets the balances held in TRES against DeBank for EVM wallets and produces a discrepancy report, whose issues Claude is told to go through with the user. An entity with no EVM wallets can skip this step.

**Reconciliation follows.** A reconciliation gap is a discrepancy between the on-chain balance and the book balance. In Step 4, `tres-recon-gaps` fetches the gap data, displays it, and helps the user resolve the differences. When no gaps exist, the step finishes quickly.

**Cost basis closes the group.** Step 5 hands over to `tres-cost-basis`. It walks through strategy selection if that is needed, triggers the cost basis calculation, and surfaces results for each asset along with any financial issues. Reevaluations, spec-ID rules and related cost basis operations are covered as needed. The onboarding skill instructs Claude to review the financial issues that come up at this stage, and it names two kinds: negative balances and missing fiat prices.

After each of these steps, Claude is told to summarize briefly what was accomplished and to ask whether the user is ready to move on.